# `resourceDomains` in an MCP App's CSP

`resourceDomains`, set under `_meta.ui.csp` on a resource's content entry, lists external origins from which an MCP App's sandboxed frame may load scripts. An MCP App is interactive UI that an MCP server renders inside a Claude conversation. By default its frame runs only inline or same-origin scripts, so the JavaScript quickstart lists `https://unpkg.com`; without that entry, importing the SDK's browser client `App` from unpkg.com is blocked. In production, serve the client script from your own origin or bundle it into the HTML, and list only that origin.

```js
_meta: { ui: { csp: { resourceDomains: ['https://unpkg.com'] } } },
```